# How to Build a Zoom Mail Plugin That Writes Into the Composer

A Zoom Mail plugin is an app that runs inside the Zoom Mail tab of the Zoom client. These steps come from the Zoom Mail reference in the partner-built Zoom plugin for Claude, published in Anthropic's knowledge-work-plugins repository.

**Step 1: Load the Zoom Apps SDK.** Install the package with `npm install @zoom/appssdk`, or add the CDN script to the page with `<script src="https://appssdk.zoom.us/sdk.js"></script>`.

**Step 2: Pick a safe variable name.** The SDK already defines `window.zoomSdk` globally, so writing `let zoomSdk` triggers a redeclaration error. The reference assigns the global to a variable called `sdk`.

**Step 3: Configure the app.** Call `sdk.config()` with the capability `insertContentToMailActiveEditor`. When the app is running in Zoom Mail, the response's `runningContext` is "mailTab". The example treats an error from this call as a sign that the app is not inside the Zoom client.

```javascript
let sdk = window.zoomSdk;

async function init() {
  try {
    const configResponse = await sdk.config({
      popout: true,
      capabilities: ['insertContentToMailActiveEditor'],
      version: '0.16'
    });
    console.log('Running in context:', configResponse.runningContext);
  } catch (error) {
    console.error('Not running inside Zoom client:', error);
  }
}
```

**Step 4: Insert content.** The method of the same name places HTML into the active mail composer. That HTML has to comply with Tiptap HTML specifications.

```javascript
await sdk.insertContentToMailActiveEditor({
  html: '<p>This content will be inserted into the email body.</p>'
});
```